**What does `display: "titles"` do, and is it generally available?**

It requests thinking titles, which are still in beta. With `display: "titles"`, Claude Sonnet 5.6 can stream short titles that say what it's working on, and your interface can render them as a progress indicator. A coding assistant, for example, could update a status line with each title as it arrives.

Titles take the place of the thinking summary, the text you'd get with `display: "summarized"`. They aren't an extra layer on top of it, so choose the one your interface needs. The beta isn't limited to Claude Sonnet 5.6: thinking titles are in beta on Claude 4 and later models.